The Epiq AI plugin for Claude accepts natural language queries, meaning questions written in ordinary words. According to its Claude marketplace listing, users can discover and analyze key information and documents this way. The same listing presents the plugin as a means of accelerating fact research in legal and compliance matters by bringing Epiq AI project and matter information into Claude.